RFC 8785, the JSON Canonicalization Scheme, is the canonicalization standard used for leaves in the Access Transparency transparency log. A leaf is the Merkle tree entry that an Access Transparency event becomes when it is appended to an organization's log. The log is in beta and is read through Anthropic's Compliance API. A verifier rebuilds the leaf for an event before checking the event's inclusion proof, and RFC 8785 governs the canonical JSON form in that step. The text is at https://www.rfc-editor.org/rfc/rfc8785.